**Where does Claude Code keep the browser sign-in for an Entra-protected gateway? Is it encrypted?**

When your organization lets Claude Code sign in to a gateway or an Amazon Bedrock proxy with the browser instead of the Entra broker (the operating system's Microsoft sign-in component), the sign-in stays on the developer's computer. It includes a refresh token if Microsoft Entra returns one. On Linux and Windows, the sign-in is stored in `.credentials.json`, and that file is unencrypted. Some Windows computers use Windows Credential Manager instead of the file. A developer can delete the stored sign-in by running `claude auth logout` in the terminal.